**Q: I'm new to this. When claude-md-improver decides whether my CLAUDE.md is any good, what is it looking at?**

The claude-md-improver skill, in the CLAUDE.md Management plugin (anthropics/claude-plugins-official), checks each CLAUDE.md project context file against a quick assessment checklist of six criteria.

Four are weighted High:
- **Commands/workflows documented**: are build, test and deploy commands present?
- **Architecture clarity**: can Claude understand the codebase structure?
- **Currency**: does the file reflect the current codebase state?
- **Actionability**: are instructions executable, not vague?

Two are weighted Medium:
- **Non-obvious patterns**: are gotchas and quirks documented?
- **Conciseness**: is the file free of verbose explanations and obvious information?

The checklist is the short version. Detailed rubrics are in the skill's `references/quality-criteria.md` file.